Ravi administers developer laptops at a retailer. One engineer with a lapsed GitHub connection gets an immediate explanation when requesting a cloud review of a pull request. Another, in the same state on an older install, sees no such message before launch.

The difference is the Claude Code version. A pull request ultrareview, started with `/code-review ultra <PR#>` or `claude ultrareview <PR#>`, clones the repository in the cloud with the GitHub account connected to the user's Claude account. Before v2.1.248, Claude Code didn't check before launch whether an account was connected or whether that account could read the PR's repository.

From v2.1.248, Claude Code asks the server before creating the cloud session and refuses the launch if the clone would fail, without spending a free run or billing usage credits. Ravi's engineers can reconnect with `/web-setup`, where available, or at https://claude.ai/connect-github, then rerun a minute later.